Rangi, a landscape contractor, has tried to confirm who he is on Claude with his license and then with his passport, in good light both times. He has now run out of tries and still has not passed.

At this stage of identity verification on Claude, the step to take is contacting Anthropic. A user who has used their attempts and still cannot verify can reach out through the help form linked in the Claude Help Center article "Identity verification on Claude", and Anthropic will take a look.

A help form linked in that article also serves people who simply have questions, whether about identity verification, their data, or the verification process. It is different from the appeal form, which is for someone who believes their account was wrongly banned.